**CLAUDE.md and the onboarding of new engineers**

CLAUDE.md is a file that documents repository conventions, environment setup and project-specific behaviors for Claude Code, the agentic coding tool made by Anthropic. In its guide to scaling agentic coding across an engineering organization, Anthropic gives the file a role in bringing new developers onto a project.

Part of that role comes from the file's location. The guide advises checking a project-level CLAUDE.md into the root of the repository. A new hire who starts on the project then inherits, automatically, the configuration and context that everyone else has.

The guide also wants people to read the file, and it recommends listing that review on the developer onboarding checklist. The goal is twofold: an understanding of the codebase, and an understanding of how to use Claude Code in that context. A newcomer might find the current focus areas there, along with key architectural patterns, testing and code standards, and development environment requirements. Anthropic calls this living documentation that holds Claude Code in line with evolving practices. On projects whose patterns differ significantly between branches, the guide suggests keeping branch-specific content for each context.

Among the impact indicators that Anthropic lists, onboarding duration bears most directly on new hires: it measures how quickly they reach meaningful productivity. Two neighboring indicators also concern people. Developer satisfaction comes from surveying engineers about repetitive versus creative work, and cross-functional efficiency tracks how often other teams require dedicated engineering support for prototyping and testing.